**Q: Can I reuse an Azure Key Vault key, or a multi-region KMS key, as the encryption key for a Claude Platform on AWS workspace?**

Neither qualifies. Customer-managed encryption keys (CMEK) on Claude Platform on AWS must be AWS KMS keys, and keys from Azure Key Vault or Google Cloud KMS cannot be registered. The KMS key has to meet these conditions:

- It is a single-region key.
- It lives in the same AWS account as the workspace that it is attached to.
- It is in that workspace's region.
- Its key policy grants access to the service principal `aws-external-anthropic.amazonaws.com`.

A KMS key held in another AWS account or another region therefore doesn't fit either.